# The cleanup command that erases your data

After upgrading the agents behind a recipe-planning app, a developer sees two folders on the host: one for the old release of self-hosted Claude Managed Agents and one for the new. Wanting to tidy up, he is about to run his usual teardown in the old folder, assuming it only touches leftovers.

On Docker Compose, the old and new directories control the same stack. The `-v` option on `docker compose down` deletes the database, so this command destroys the live data from either directory:

```bash
docker compose down -v
```

The old folder is no safer a place to run it than the new one. The same warning covers the upgrade itself, where the old stack is stopped with the plain form:

```bash
docker compose down
```

The old archive, images, and settings should also be kept, because a rollback uses them.